A remote session that bypasses permissions does not show that bypass on the tool requests the server sends to the user's computer. Anthropic's Compliance API reports `auto` or a stricter mode for it instead. More generally, the mode sent with a request can differ from the one the session itself runs in. In remote session messages, the mode that travelled with the request is found on the `remote_tool_call` Control block in `caller_permission_mode`, with values such as `plan`, `acceptEdits` and `default`, and more values may be added.